A team whose hardest problem is still unsolved, because prior models could not cope with its complexity, its length, or its ambiguity, has the kind of work that suits Claude Fable 5. Hard problems like these are where teams see the best results from the model, particularly complete projects measured in hours, days, or weeks of human time. Easy test cases give a misleading picture: Claude Fable 5 performs them dependably, yet trials limited to such cases tend to make it look less capable than it is.